**The Signature and Type checks**

The Signature check in Enterprise Managed Auth for Claude connectors (Team and Enterprise plans) passes when the identity assertion, a signed JWT, verifies against a key from the issuer's key set. The authorization server accepts ES256 and RS256. It rejects every other `alg`, among them `none` and HMAC algorithms such as HS256. The Type check follows and requires the `typ` header to be `oauth-id-jag+jwt`. If the JWT library in use doesn't test that header, the developer has to add the test.